According to its Claude marketplace listing, the Supabase connector lets Claude carry out four kinds of hands-on work in a Supabase project. Claude can execute SQL queries on PostgreSQL databases, design table schemas and modify them, deploy serverless edge functions, and configure user authentication.